Using fallback credit costs nothing in itself. This Claude Platform beta (header `fallback-credit-2026-07-01`) works by repricing part of a retry sent to another model after a refusal. The tokens that the refused request read from its cache are billed at the fallback model's cache read price instead of that model's cache write price. Cache read prices differ by model, so no single rate applies. The remainder of the retry is charged at the usual model prices.